A security lead at a logistics company, Tomas, turned on `CLAUDE_CODE_SUBPROCESS_ENV_SCRUB=1` for his team and planned to relax their Claude Code permission rules. During a check he noticed that an internal passphrase, stored under an ordinary variable name with an ordinary-looking value, was still visible to Bash commands.

That is expected. The subprocess environment scrub removes credentials from the processes Claude Code starts, and it spots a credential in two ways: the variable's name, or the shape of the variable's value. A secret that looks like a credential in neither respect stays in the environment.

Tomas should keep the scrub on and also keep his permission rules narrow. The scrub is meant to be one layer working alongside those rules, and it should not serve as the only control.